To deploy a first agent that has memory, a developer can either visit the Claude Console or use the CLI (command-line interface) that Anthropic provides. Anthropic named both routes when it released the feature in public beta, and it pointed developers to the documentation to learn more about memory on Claude Managed Agents.